`source.type` in a Claude API `document` block with citations enabled declares how the document's content is delivered. A value of `"text"` means inline plain text, and `"base64"` means a PDF encoded into the request. With `"url"` the PDF sits at a web address, and with `"file"` the content was uploaded earlier through the Files API.

```json
{
  "type": "document",
  "source": {
    "type": "text",
    "media_type": "text/plain",
    "data": "The office opens at nine."
  },
  "citations": { "enabled": true }
}
```